**Fitting a Claude 3-era model to a specialized domain**

A team that wants a model to handle its own subject area does not have to retrain it. Writing the relevant domain knowledge into the prompt adapts the model's responses while the model itself stays unchanged. Anthropic's Claude Cookbook guide to retrieval augmented generation, dated July 2, 2024, treats this in its evaluation questions, which were written for Claude 3-era models, as a key advantage of the practice known as prompt engineering.